# Safety review: what to check before using a shared skill in Claude

Someone has shared a skill with you in claude.ai or the Claude desktop app. A skill is a directory with a `SKILL.md` instruction file and sometimes scripts and other resources. This review covers what to do before Claude uses it.

## Know the risks

Two risks are the most significant:

- **Prompt injection**, which allows Claude to be manipulated into executing unintended actions.
- **Data exfiltration**, caused by malicious package code or by prompt-injected data leaks.

Install skills only from sources you trust.

## Don't assume it was vetted

Anthropic doesn't review skills that other people share with you, and it doesn't review skills that you upload yourself. The instructions in a skill and any scripts it carries run as part of your conversation. Open the skill and read `SKILL.md` and its other files before using it.

## Check whether it's already on

On an Enterprise plan, a shared skill can arrive turned on, and claude.ai shows a notice when that happens. If you don't want Claude to use it, turn off the switch at the top of the skill's page. When the page has no switch, turn the skill off from its menu.

## Turn it on after reading

Once you've read the files and decided to use the skill, select **Turn on** or **Enable** on its row or in its three-dot menu, depending on what your list shows. Alternatively, open the skill and use the switch or the **Enable** button at the top of its page.